**Marking pastes inside a prompt (TypeScript Agent SDK)**

When pasted text sits in the middle of a user's prompt, Claude benefits from knowing which words the user wrote and which were pasted. An app on TypeScript Agent SDK v0.3.280 or later can list those spans, one string per paste, in the `inline_pastes` field of an `SDKUserMessage`, and Claude Code may then put `<pasted_content>` tags around each span in place. Entries past the first 100 that aren't blank have no effect. With multiple text blocks in `message.content`, wrapping reaches only pastes that make up an entire block or appear in the final text block.

```typescript
const message: SDKUserMessage = {
  type: "user",
  message: { role: "user", content: "Rewrite SELECT * FROM orders so it returns ten rows" },
  inline_pastes: ["SELECT * FROM orders"],
  parent_tool_use_id: null,
};
```